`userZak`, `userToken` and `userSSOTokenDelete` are the operation IDs of the three token-related endpoints in the Zoom Users API, according to the partner-built Zoom plugin in Anthropic's knowledge-work-plugins repository. The first gets the user's ZAK and has `me` fixed in its path. The second gets a user's token, and the third revokes a user's SSO token; those two share one path and differ by method.

```
GET    /users/me/zak          userZak
GET    /users/{userId}/token  userToken
DELETE /users/{userId}/token  userSSOTokenDelete
```